**I'm writing my first SKILL.md file. Can I name the skill anything I like, say with capitals, spaces and the word Claude in it?**

No, the `name` field in an Agent Skill's SKILL.md frontmatter follows strict rules. According to Anthropic's January 22, 2026 article on Agent Skills, it can be at most 64 characters long and may use only lowercase letters, numbers, and hyphens, which rules out capitals and spaces. It also can't contain XML tags or the reserved words "Anthropic" or "Claude." Anthropic's own example satisfies all of these rules:

```yaml
name: brand-style-guidelines
```